**Lecture excerpt: what "continue" means when a response is cut off**

Picture a student asking `claude-opus-5-6` for a 20,000-word guide to SQL indexes. The model finishes its thinking, begins the text, and reaches `max_tokens` partway through a sentence. Sending the prompt afresh would start the work over. Resumable Messages, which is in beta on the Claude API, offers another route: the turn pauses, and a later request with a resumption token obtains the rest of that same guide.

Consider what the first response holds at the pause. It sorts its output into two places. The `thinking` block is complete, so it appears in `content`. The half-written text appears in `incomplete_content` as an `incomplete_text` item. The token sits in `stop_details.resumption`, whose type is `available`, and it stands in for the incomplete block.

Now ask which of these the application returns. It sends the complete `thinking` block, in an assistant message, and the token. It does not send the partial text, because the API replays incomplete blocks when the turn resumes.

The second response surprises many students. They expect only the missing tail. In fact the `text` block arrives whole, containing the words written before the pause along with the new ones. If this response has the `stop_reason` `end_turn`, the turn is finished. Two requests were made, yet the result is one assistant turn: the `thinking` block comes from response 1 and the `text` block comes from response 2.

Reaching `max_tokens` is only one trigger. The server timeout and a `pause_turn` stop can also lead the API to pause and return a token.